# How to Set Up Claude Opus 5.5 and an Embedding Model in LlamaIndex (Python)

These steps follow the Claude Cookbook notebook "RAG pipeline with LlamaIndex" (March 1, 2024). They prepare the two models that its retrieval-augmented generation (RAG) pipeline needs: Claude as the LLM, and a Hugging Face embedding model.

**1. Install three packages.** Run these lines in a notebook cell. The first is LlamaIndex itself, and the other two are its Anthropic LLM package and its Hugging Face embeddings package.

```python
%pip install llama-index
%pip install llama-index-llms-anthropic
%pip install llama-index-embeddings-huggingface
```

**2. Provide your Claude API key.** The key goes into the `ANTHROPIC_API_KEY` environment variable. Swap the placeholder text for your own key.

```python
import os
os.environ["ANTHROPIC_API_KEY"] = "YOUR Claude API KEY"
```

**3. Create the LLM.** Import the `Anthropic` class from `llama_index.llms.anthropic` and pass the model ID. The string `claude-opus-5-5` selects Claude Opus 5.5.

```python
from llama_index.llms.anthropic import Anthropic

llm = Anthropic(model="claude-opus-5-5")
```

**4. Create the embedding model.** Embeddings in this pipeline come from `BAAI/bge-base-en-v1.5`, loaded through the `HuggingFaceEmbedding` class. The argument is named `model_name` here, while the `Anthropic` class takes `model`.

```python
from llama_index.embeddings.huggingface import HuggingFaceEmbedding

embed_model = HuggingFaceEmbedding(model_name="BAAI/bge-base-en-v1.5")
```

In the notebook's run, this setup cell displayed download progress for several files, among them `config.json`, `tokenizer.json` and a 438M `model.safetensors`. Once it finishes, the `llm` and `embed_model` variables hold the two models that the rest of the pipeline is configured with.